One typo in an administrator's sandbox policy can cost very different amounts depending on the Claude Code version. Before v2.1.283, a bad value outside `credentials` wiped out nearly everything, because only `credentials` survived and all other fields were discarded. Starting with v2.1.283, Claude Code checks each field separately, leaves the block in place, and prints a warning identifying the broken field and its fate. This per-field handling applies to the `sandbox` block of managed settings, the organization-deployed settings that sit above user and project settings.